Marcus, a solo IP practitioner, has two worries after setting up the Legal Builder Hub plugin from Anthropic's `claude-for-legal` repository. He wonders whether his settings will vanish when the plugin updates, and he wants searches to cover a skill collection that a friend maintains on GitHub.

His settings live in one file, which survives plugin updates:

```
~/.claude/plugins/config/claude-for-legal/legal-builder-hub/CLAUDE.md
```

That same file holds the list of registries, the GitHub collections of community skills that the hub watches. By default the list ships empty except for `lpm-skills`, so his friend's collection is not on it yet. If Marcus trusts that registry, he has two ways to add it. He can run `/legal-builder-hub:registry-browser`, or he can open the `CLAUDE.md` file above and edit it directly.